**Coming from Bedrock, where I got used to base64-only images and a 5 MB cap. Does Microsoft Foundry list the same rules for Claude?**

It doesn't. Microsoft Foundry supports Claude vision (image input) through the Messages API for all models, and its availability entry has no note that restricts the image source type or the image size. The base64-only rule and the 5 MB limit per base64-encoded image are notes attached to the Messages API on Amazon Bedrock and Amazon Bedrock (bedrock-runtime).

One difference runs the other way. Amazon Bedrock lists vision in Claude Managed Agents, with base64 sources only, while Microsoft Foundry's vision entry covers the Messages API alone.